**Writing one wrapper that sends Claude Opus 5 requests to several clouds. How many different model strings do I need to handle?**

Three. Most platforms take the plain ID `claude-opus-5`, and Amazon Bedrock uses two prefixed forms of its own:

| Platform | Model ID |
| :-- | :-- |
| Claude API, Microsoft Foundry, Claude Platform on AWS, Claude Models on Google Cloud (Google managed or Anthropic managed) | `claude-opus-5` |
| Amazon Bedrock | `anthropic.claude-opus-5` |
| Amazon Bedrock (bedrock-runtime) | `global.anthropic.claude-opus-5` |

A wrapper can therefore default to `claude-opus-5` and special-case the two Bedrock entries. Branch on the platform rather than on the cloud vendor, because Claude Platform on AWS uses the unprefixed ID even though it has AWS in its name.